Andy Fang, co-founder and CTO of DoorDash, described his coding history to Boris Cherny in Anthropic's Office Hours interview. Back in 2013, he said, he was writing all the DoorDash code directly himself in a dorm room at Stanford. As the company scaled he stopped coding, and he did not ship production code in the DoorDash code base again until he was using the coding agent Claude Code. Fang called this "a major comeback."